**Comparing the Four Supported Sandbox Providers for Claude Managed Agents**

Self-hosted sandboxes, announced by Anthropic in public beta on May 19, 2026, let a Claude Managed Agent execute tools in an environment the customer configures. Any sandbox client can be used. Four managed providers are supported as starting points, and they take care of compute and isolation. The descriptions below follow Anthropic's announcement.

**Cloudflare** runs sandboxes at scale on microVMs and lighter-weight isolates. Customers control outbound network requests through zero-trust secrets injection, customizable proxies that audit, reroute or modify egress (outbound traffic), and connections to internal services over Cloudflare's network.

**Daytona** provides full composable computers that are long-running and stateful. The same primitive serves a quick burst of work or an agent that works for hours. During a session the sandbox stays accessible over SSH or an authenticated preview URL, or it can be paused and restored with its full state preserved.

**Modal** is a cloud platform built for AI workloads. Its sandboxes share a foundation with Modal's functions, storage and networking primitives. Anthropic's announcement credits Modal's custom container runtime with sub-second startup on any image, scaling to hundreds of thousands of concurrent sandboxes, and CPU and GPU resources on demand.

**Vercel** combines VM security, VPC peering and bring your own cloud with millisecond startup time. Managed Agents handles the model, tools and session state, and the Vercel Sandbox firewall injects credentials at the network boundary so that they never enter the sandbox.

Two of the descriptions give a startup speed: sub-second for Modal and millisecond for Vercel. Two address secrets: Cloudflare through zero-trust secrets injection and Vercel through credential injection at its firewall.